Scrolling through full agent definitions, long prompts included, is how a developer at a moving-company quote service finds the ID of the agent he wants to debug. He would rather have one short line per agent that he can `grep`.

Anthropic's `ant` CLI produces that for Claude Managed Agents (beta):

```sh
ant beta:agents list --transform '{id,name,model}' --format jsonl
```

`--transform` takes a GJSON path, and on a list endpoint it runs once per item, so `'{id,name,model}'` cuts every agent down to those three fields. `--format jsonl` prints JSON Lines, one JSON value per line, which is also the format to use when scripts read lists. Setting the format matters interactively too: at a terminal with no `--format`, a list command opens the `explore` interface, which ignores `--transform` on lists.